**`forwardSubagentText` option**

`forwardSubagentText` is a boolean TypeScript Agent SDK option for `query()` with a default of `false`. Setting it to `true` forwards a subagent's text and thinking blocks as assistant and user messages that have `parent_tool_use_id` set, which lets a consumer render a nested transcript. Without the option, Claude Code omits the text and thinking blocks of any subagent that runs in the foreground.

```typescript
options: { forwardSubagentText: true }
```